A finance systems lead at a mid-sized firm has watched her controllers use an assistant on their desktops to draft accruals and explain monthly variances. She now wants the same work to run behind the company's own workflow engine, without maintaining a second set of instructions.

Anthropic's GitHub repository anthropics/financial-services has a template for this: the Month-End Closer managed-agent template, in `managed-agent-cookbooks/month-end-closer`. It covers accruals, roll-forwards and variance commentary, and it is the Managed Agent cookbook for `POST /v1/agents`.

No second copy is needed because the template has the same source as the `month-end-closer` Cowork plugin. Every agent in the repository ships both ways, as a Cowork plugin that analysts install and as a Claude Managed Agent template that a platform team deploys. The template directory is a deploy manifest that references the system prompt and skills of the matching plugin.